**Q: What did CodeRabbit use the Claude Marketplace for?**

According to the customer spotlight in Anthropic's September 23, 2026 announcement, CodeRabbit used the Claude Marketplace to put part of its Anthropic commitment toward Vercel. Vercel is where CodeRabbit's coding agents run. The Anthropic commitment here is a customer's committed Anthropic spend, a portion of which can be used for purchases in the Claude Marketplace. CodeRabbit was one of three customers in the spotlight. The other two, Power Digital and ThoughtSpot, did the same with Snowflake, where their data lives.